**New to supporting this app. What actually runs the chats and Code sessions in Claude Desktop on 3P? Is it a separate program?**

Yes. Claude Desktop on third-party (3P) uses an agent helper, a signed binary, to run chats, tasks, and Code sessions. The app launches it when a user works in the Claude tab or the Code tab. Normally the helper is stored under the app's user-data directory. The exception is the Windows offline installer: with that installer, the agent helper sits inside the installed app package instead.